**I lowered effort on Claude Opus 5 to get shorter answers, but the replies are about as long as before. Is the parameter being ignored?**

What you're seeing is expected. On Claude Opus 5, the effort parameter (`output_config.effort` in the Messages API) governs the volume of thinking. It isn't a control for the length of the visible reply, so moving between levels won't dependably make responses shorter.

Ask for the length you want in the prompt itself, for example "Answer in three sentences." Choose the effort level separately, based on how much thinking the task needs: `low` and `medium` remain useful on Claude Opus 5 for reducing token cost and response time.